# Decision guide: firewall rule or mirrored networking for Claude Code on WSL2

Two fixes exist when Claude Code on WSL2 cannot detect a JetBrains IDE running on Windows.

**Choose the Windows Firewall rule if you run Windows 10 or want to keep your WSL2 networking mode.** This is the recommended option. Run `hostname -I` in WSL and build the subnet from the address's first two segments plus `.0.0/16`, so that `172.21.123.45` becomes `172.21.0.0/16`. In PowerShell as Administrator, with the range adjusted to your subnet, run:

```powershell
New-NetFirewallRule -DisplayName "Allow WSL2 Internal Traffic" -Direction Inbound -Protocol TCP -Action Allow -RemoteAddress 172.21.0.0/16 -LocalAddress 172.21.0.0/16
```

Close and reopen the IDE and Claude Code afterward.

**Choose mirrored networking if you run Windows 11 22H2 or later and want the plugin to listen on loopback only.** Add this to `.wslconfig` in your Windows user directory, then run `wsl --shutdown` from PowerShell:

```ini
[wsl2]
networkingMode=mirrored
```

**Why loopback matters.** The plugin runs a local MCP server called `ide`. Its listening interface is set by **Accept connections from all network interfaces**, found at **Settings → Tools → Claude Code [Beta] → Networking (Advanced)** and on by default on Windows. When it is on, your local network can reach the port, and session traffic and the auth token travel in cleartext over network connections. When it is off, only `127.0.0.1` is served. The setting is meant for cases where the CLI cannot reach the IDE over loopback, such as WSL2's default NAT networking or a remote IDE. Otherwise, disable it and restart the IDE. On WSL2, disabling it requires switching to mirrored networking first.